Priya runs a small web agency and has just found a payment provider's API key sitting in a `.env` file that a contractor committed to the shared repository. A `.env` file is a plain text file of settings and credentials that an application reads. She wants those values to live somewhere other than the repository.

The Claude marketplace lists a plugin for this purpose, called 1Password Developer Tools. According to its listing, the plugin keeps secrets, API keys and tokens out of committed `.env` files. It does so by importing and mounting them as 1Password Developer Environments.

To get it, Priya opens the listing at claude.com/marketplace/plugins/1password and uses the "Add to Claude" link, which opens in a new tab.